**Q: Most of my day goes into maintaining my catalog, so that's what I care about. Which tools does Claude's Shopify plugin have for working on products, and is there anything for photos?**

Five of the tools in the Shopify plugin for Claude deal with products:

- `search_products`
- `get-product`
- `create-product`
- `update-product`
- `bulk-update-product-status`

Going by their names, they cover finding products, retrieving one, creating one, updating one, and changing product status in bulk. For photos, the plugin also includes a tool called `upload-image`. The punctuation varies between names: `search_products` is written with an underscore, while the other four product tools and `upload-image` use hyphens. These six are part of the 24 tools on the plugin's Claude marketplace listing.